**I'm new to long agent runs. I assumed Claude Code's history summary carries everything forward, so the agent doesn't need to keep notes. Is that right?**

No. The anthropics/cwc-long-running-agents README names two gaps: a fresh session has no memory of what the previous one did, and when a long session fills its context window, Claude Code summarizes the history, which loses detail.

Its answer is the agent-maintained handoff. The agent scopes each session to one feature. It writes to a structured `PROGRESS.md` as it works and re-reads that file first thing on every restart. It also runs `git add` and commits at meaningful checkpoints, so `git log` serves as a second record. The hook `commit-on-stop.sh` is the backstop, catching whatever is still uncommitted at session end.